**Deciding whether to promote a plugin build**

A release pipeline should make a new build the served version only in two cases: its scan completed with `pass` or `warn`, or there is no scan at all. Every other outcome means holding the build back in that run and retaining its version ID. The Plugins API for Claude Enterprise organizations shows the outcome in `content_scan`, which is `null` when unscanned. The build arrives through the request below, sent after noting the plugin's `latest_version_id`:

```
POST /v1/organizations/plugins/{plugin_id}/versions
```